`modified` is a frontmatter field in Claude Code auto memory files, the markdown notes Claude saves for itself across sessions. It holds the time of the write as an ISO 8601 timestamp. Claude Code records it when Claude writes a memory file that begins with YAML frontmatter. The value indicates how current the stored fact is, which is useful to you and also to Claude when it reads that memory back.